The `type` field of each content block in a Messages API response identifies Claude's tool calls: they have the type `tool_use`. In Python, filtering the response's `content` on that value gathers all of them into a list:

```python
calls = [b for b in resp.content if b.type == "tool_use"]
```

Here `resp` is Claude's response. The resulting `calls` list holds every tool call in the response, not only the first, which matters because each call needs its own result.